**Q: I set `max_content_bytes` on my Claude API telemetry destination, but it's in `metadata_only` mode. I assumed the value gets wiped in that mode. Should I set it again later?**

There's no need, because the value isn't wiped. A telemetry destination in the Claude API (beta) whose `traces.content_mode` is `metadata_only` keeps its `traces.max_content_bytes` value. The limit just has no effect in that mode. It starts to apply once `content_mode` is `content`, and from then on the API shortens longer prompts, responses, tool inputs and tool outputs to that size before delivering a span.

New destinations default to `metadata_only`, so a byte limit supplied at creation without a content mode is stored but not yet in force.